A developer of a sheet-music annotation tool keeps his settings files in a dotfiles repository. After signing in to the Claude API from the terminal, he needs to know which new files hold settings and which hold secrets.

`ant auth login`, the browser sign-in of the `ant` CLI for the Claude API, stores an OAuth profile as two files inside the config directory, `$ANTHROPIC_CONFIG_DIR`:

- `configs/<profile>.json` contains the profile's settings.
- `credentials/<profile>.json` contains its tokens.

Where that directory sits by default depends on the system. Linux and macOS use `~/.config/anthropic/`, unless `XDG_CONFIG_HOME` is set, in which case `ant` uses `$XDG_CONFIG_HOME/anthropic`. Windows uses `%APPDATA%\Anthropic`. To see the folder in use on his machine, he runs `ant auth status` and reads the `Config dir` value. The `credentials/` folder is the one holding tokens.